A deferred definition, under the Claude API beta `inline-tools-2026-09-15`, is a tool defined by value with `defer_loading: true` placed inside `definition`. It must never carry the cache marker `cache_control`. A definition that is not deferred may have the marker in one place only, either on the `tool_addition` block or in the definition. This deferred example therefore has no marker:

```json
{
  "type": "tool_addition",
  "tool": {
    "type": "tool_definition",
    "definition": {
      "name": "export_report",
      "description": "Export a report as CSV.",
      "input_schema": {"type": "object", "properties": {}},
      "defer_loading": true
    }
  }
}
```